**When a Claude Desktop key outranks user settings but can still be replaced**

Certain Claude Desktop on 3P configuration keys win over a user's or project's Claude Code settings in Code sessions, yet can lose to a Claude Code policy that the organization deployed separately. The reason is how they are delivered: the app converts them into Claude Code managed settings and hands them to the session. Keys handled this way, `blockReadsOutsideWorkingDirectories` among them, are described as applied as managed policy.